# The Get chat messages endpoint in the Claude Compliance API

The Claude Compliance API offers an endpoint called Get chat messages, which returns the message history and file metadata of a single chat:

```
GET /v1/compliance/apps/chats/{claude_chat_id}/messages
```

The path parameter `claude_chat_id` is a tagged ID, meaning an identifier with a prefix that names its kind, such as `claude_chat_abc123`. One request addresses one chat.

At the top level, the response repeats the chat's `id` and holds the conversation in an array named `chat_messages`. Every entry in that array has its own `id`, for example `claude_chat_msg_abcd1234`, along with `content`, `created_at`, `artifacts` and `files`. The `content` field is an array of blocks, and each block has one of three types: `text`, `tool_use` or `tool_result`.

The meaning of a message's `created_at` depends on who wrote it. For a human message, it records the moment the person sent it. For an assistant message, it records the moment the assistant finished its last content block.

Two fields describe documents rather than carrying them. The `artifacts` field lists versioned documents that the assistant generated or updated in that message. Each entry has an `id`, an `artifact_type` (a MIME-like value such as `application/vnd.ant.code`), a `title` and a `version_id`. The content comes from `GET /v1/compliance/apps/artifacts/{artifact_version_id}/content`, which is addressed by the version ID.

The `files` field covers binary attachments that the user uploaded. Its entries include `id`, `filename`, `created_at`, `mime_type` and `md5`. The `md5` value is lowercase hex, was recorded at upload time, and is null when no stored hash is available. The file itself is fetched from `GET /v1/compliance/apps/chats/files/{claude_file_id}/content`. Both `artifacts` and `files` can be null.